**I've worked with plenty of finance systems and reporting is what I check first. Which tools does the QuickStart plugin for Claude have for reports?**

Five of the 24 tools in QuickStart's Claude marketplace listing have "report" in their names:

- `report_catalog`
- `describe_report`
- `configure_report`
- `report_filter_values`
- `run_report`

The names refer to a catalog of reports, the description of a report, its configuration, the values for its filters, and running it. QuickStart is listed as "AI-powered accounting", and reporting is one of the five areas that its listing says it brings into Claude, together with accounting, banking, subscriptions and SaaS metrics.